Every replica is needed, says the platform lead at an online chess academy. Her Kubernetes stack connects Claude to the lesson library, it already uses every connection slot allowed, and she won't give one up.

Those slots are the capacity of a Claude Enterprise MCP tunnel, which caps the number of tunnel clients that can connect. A client refused at the limit waits, repeating `relay authenticated` in its log. The normal remedy is to stop an unneeded client and stay below the tunnel maximum, for example by lowering `gateway.replicaCount` on Helm.

A Helm install that has to run at the limit takes a different step: change the rollout strategy. A rollout adds a pod, which is worth remembering when no slot is free. If the tunnel is a research preview one, this guidance holds only on release 3.0.0 or later.